A team still deciding whether Claude Opus 4.6 fits its product, or one that has already started building on the model, is the intended viewer of an Anthropic session with Shortcut and Hex. According to Anthropic, it delivers concrete insights at the practitioner level that viewers can apply right away. Its title is "Building Products on Claude Opus 4.6 — A Customer Success Story with Shortcut and Hex."